**CLAUDE.md files in Claude Code**

CLAUDE.md files are one of the two memory systems in Claude Code. They hold user-defined instructions and rules, such as coding standards, project architecture and workflows. The developer writes these files and checks them into source control. That authorship is what separates them from Claude Code's other memory system, auto memory, where Claude records learnings and patterns itself. The two are complementary ways of giving Claude Code knowledge that persists across sessions.